**Telling where you are in a list of Managed Agents sessions**

Two null checks show a client's position in the results of the Claude API's beta `GET /v1/sessions` endpoint (List Sessions, Managed Agents). Having no further results is signaled by a null `next_page`, and being on the first page is signaled by a null `prev_page`. Otherwise these fields hold opaque cursor strings. The sessions themselves arrive as `BetaManagedAgentsSession` objects, in the array named `data`.